The `assistant` and `user` roles alternate in the history that a manual loop keeps for Claude's beta browser toolset (Anthropic Python and TypeScript SDKs, no tool runner). Each `assistant` message holds the entire `response.content`. The `user` message after it holds `results`: one `tool_result` block for every toolset call of that turn, skipped calls included, in the order the calls appeared.

```typescript
messages.push({ role: "assistant", content: response.content });
// run or skip each call, filling results
messages.push({ role: "user", content: results });
```